An IT administrator is answering questions from colleagues who use Claude at work. One asks whether Anthropic's researchers scroll through people's chats when they study how the products are used.

The accurate reply concerns Clio, the system Anthropic uses for aggregated, privacy-preserving analysis. When Clio is run for research or to analyze product usage in aggregate, it provides Anthropic employees no access to raw user conversations or to customer-specific data. What comes out of the system is general patterns and trends, anonymized and aggregated automatically.

The administrator should keep the condition attached when repeating this, since the statement is about Clio in its research and aggregate-analysis role. Anthropic also operates a different version of Clio to improve its safety systems. Results from those runs can be linked back to individual accounts, and strict access controls restrict viewing to a small number of authorized staff.